**Q: I've built a few Claude Code plugins and want the full list of manifest fields, not a summary. Where in the plugin-dev toolkit do I look?**

Open manifest-reference.md, one of the reference files of the plugin-structure skill in the plugin-dev toolkit (repository anthropics/claude-plugins-official). The skill's README calls it a "Complete `plugin.json` field reference", where `plugin.json` is the plugin manifest. The file contains descriptions and examples for all fields, the rules for path resolution, and validation guidelines. It also sets minimal manifest examples against complete ones. The skill's core SKILL.md covers manifest fields too, while manifest-reference.md is the detailed documentation meant for a deeper look.